Logged in as `dana`, a developer at a florist's delivery service pastes a setup command on the shop's Mac. The routing agent's background process runs as `agentsvc`, though, and Dana would also like the files somewhere other than the suggested place.

She is preparing macOS for memory stores in self-hosted Claude Managed Agents (beta on the Claude API), where the worker process must be able to write under `/mnt/memory`. The standard command is:

```bash
sudo mkdir -p /System/Volumes/Data/mnt/memory && sudo chown "$USER" /System/Volumes/Data/mnt/memory
```

`$USER` expands to her own username, `dana`. Because the worker runs as someone else, she substitutes that name:

```bash
sudo mkdir -p /System/Volumes/Data/mnt/memory && sudo chown agentsvc /System/Volumes/Data/mnt/memory
```

A different location is allowed, provided she changes the path in the `/etc/synthetic.conf` line, which defines where `/mnt` points, to match it. Anthropic has tested only `/System/Volumes/Data/mnt`.